A designer in a bank's publishing team is asked why one kind of company summary looks far more cramped than the others coming from the same tool. The tool is the tear-sheet skill in the S&P Global plugin, in Anthropic's `anthropics/financial-services` repository, which produces Word documents for four audience types. The skill describes the equity research version as its densest tear sheet type, meant to feel noticeably more compressed than the other templates and to prioritize information over whitespace at every turn.

The settings are specific. Body text is 8.5pt (size: 17), smaller than the global 9pt default, because, in the skill's words, "Every half-point matters on a one-pager." Spacing is minimized: 6pt before section headers instead of the global 12pt, and 2pt after rules.